**Q: Something broke inside my MCP server while it was handling a task request, and the client did nothing wrong. What code do I send, and is a bare code enough?**

Send `-32603` (Internal error). SEP-1686, the Model Context Protocol Tasks proposal created 2025-10-20, requires (MUST) that receivers, the side that executes tasks, report internal errors with this standard JSON-RPC code. It differs from `-32602` (Invalid params), which covers cases such as a nonexistent `taskId` or an invalid cursor.

A bare code falls short of the recommendation. For any protocol error, receivers SHOULD provide an informative message that describes the cause.

SEP-1686 documents the experimental tasks feature shipped in the `2025-11-25` specification and doesn't reflect protocol changes made after it was finalized.